**Q: Pull request counts don't say much for us, since some PRs are tiny and some are huge. Can the Claude Code charts show amount of code instead?**

Two of them can. In the Claude Code analytics dashboard at claude.ai/analytics/claude-code, select the **Lines of code** view on either the **PRs with Claude Code** chart or the **Leaderboard** chart. The chart then counts lines of code in place of pull requests. On the leaderboard, that lets you look at top contributors by lines of code as an alternative to PR count. Both charts appear when contribution metrics are enabled, a public beta feature on Claude for Teams and Claude for Enterprise plans that requires connecting your GitHub organization.